Transferring a concert ticket can't be reversed, so a box-office app must never act on a request that was already answered. Its developer tracks only the replies that the app itself sent, and misses the others.

For Claude Managed Agents sessions with async tools (created with `async_tools={"type": "enabled"}`), a Python client builds a `closed` set from every result event it sees. The field that identifies the call differs by event type:

```python
def note_result(event) -> None:
    if event.type == "user.custom_tool_result":
        closed.add(event.custom_tool_use_id)
    elif event.type in ("agent.tool_result", "user.tool_result"):
        closed.add(event.tool_use_id)
    elif event.type == "agent.mcp_tool_result":
        closed.add(event.mcp_tool_use_id)
```

The event loop skips any tool-use event whose ID is in `closed`. The ticket function should check again that its `call.id` isn't in the set just before the transfer. An in-memory set is lost on restart, so call IDs and results also belong in storage that outlives the client.